**What does a web fetch result block look like?**

*Writing a parser for Claude API web fetch output. Where's the page text?*

For a text page, it is nested under two `content` levels, in `source.data`. Web fetch is a server tool, meaning the API executes it and returns a `web_fetch_tool_result` block:

```json
{
  "type": "web_fetch_tool_result",
  "tool_use_id": "srvtoolu_01HxbWnMRmbWyMfUtJKC45rA",
  "content": {
    "type": "web_fetch_result",
    "url": "https://example.com/article",
    "content": {
      "type": "document",
      "source": {
        "type": "text",
        "media_type": "text/plain",
        "data": "Full text content of the article..."
      }
    }
  }
}
```

The outer `content` is a `web_fetch_result` holding the `url`. The inner one is a `document` whose `source` has type `text` and media type `text/plain`. The `tool_use_id` identifies the `server_tool_use` block that requested the fetch.